**Getting Claude to keep a detail that an import dropped**

Suppose a memory import into Claude left out something the user wants remembered, such as a personal detail unrelated to work. On the legacy Claude memory experience, the user can supply that information directly as a memory edit. The route in the updated Settings layout begins at Settings > Your Claude, where the "Open" or "Manage" option beside Claude's memory leads to the place for adding the edit. A setting named Generate memory from chat history identifies legacy memory in this layout, while Generate memory from chats identifies the new experience.